A request through Amazon Bedrock or Claude Models on Google Cloud (Google managed) can carry a user profile ID, which identifies an end customer, and still not receive the Anthropic programs that apply to that profile. This happens when Anthropic can't match the ID to one of the platform's user profiles because the sending AWS account or Google Cloud project is unlinked. On these two clouds, the platform has to link its cloud accounts in addition to the end customer linking the profile.